An industry analyst is writing a note on workplace tools and wants to know why a company known for shared pages would bring another company's AI into its product, and which one it picked first. For Notion, product manager Eric Liu gave the answer in an interview with Anthropic. He said Notion wants to be the best collaboration platform for agents and teams, and that a key part of that mission is bringing the best agents to work natively in Notion. Claude topped the list. In Liu's words, "Claude is the number one external agent people wanted to use in Notion." Notion delivered it through External Agents, a feature built on Claude Managed Agents. The analyst should attribute the ranking to Liu, since it is his account of what Notion users wanted.